A support-ticket router written in Go reads its Claude model name from a config file. Its developer has built a lookup table that translates each config string into an SDK constant, and she edits the table whenever the team wants to try another model.

The table can be deleted. In the Anthropic Go SDK, `anthropic.Model` is an alias for `string`, so a model is passed as its plain id. The string id works for every model on every SDK version.

```go
params := anthropic.MessageNewParams{
    Model:     "claude-opus-5-6",
    MaxTokens: 16000,
    Messages: []anthropic.MessageParam{
        anthropic.NewUserMessage(anthropic.NewTextBlock("Which team handles refund tickets?")),
    },
}
```

Here `"claude-opus-5-6"` is the id of Claude Opus 5.6. Since the type is an alias, the string she loads from the config file can be assigned to `Model` directly, and switching to `"claude-sonnet-5-6"` becomes a config edit.